**I have all the program code for our legacy app, so I assume the code-modernization plugin doesn't need the job definitions and config files. Is that right?**

No. The plugin's `modernize-preflight` command looks for deployment and config descriptors as part of its source completeness check (Check 4). The examples it names are JCL, CICS CSD, `web.xml` or route configs, and cron and scheduler definitions. Without them, the command says, two things become guesswork: finding the system's entry points, and the code-to-storage join, which links code to the storage it uses. Preflight looks for whichever equivalents apply to your stack, so the files that matter depend on the technology.